The `safeguards_storage` field of an Admin API workspace request goes by `safeguardsStorage` in Java and PHP and by `SafeguardsStorage` in C# and Go. It matters during recovery in Enterprise Frontier Safeguards (beta). When a response reports that only some of the request's changes might have been saved, its message may tell you to set this field to `none` first. If it does, make that change, and only afterward send the original request again.